**I fixed a bad MCP server setup on one live session yesterday. Today's new sessions still have the old setup. Bug?**

That is expected behavior in Claude Managed Agents. Editing tools, MCP servers or permission policies through `sessions.update()` is a session-local override. It applies to the session you updated, creates no new agent version, and leaves the stored agent object exactly as it was.

New sessions take their configuration from the agent they reference, which never received your fix. To change the agent itself, update it with `POST /v1/agents/{id}`. Sessions that reference the agent by its string ID use the latest version, while sessions that pin a `version` use the one they name.